**Q: If we bring a multiplayer agent onto our team, doesn't it simply inherit the permissions of whoever is talking to it?**

No, that describes a single-player agent, which acts as an extension of one user and has that user's credentials. As Claude Academy's course Building Effective Human-Agent Teams explains it, a multiplayer agent operates as itself, under its own identity and credentials. Because of that separate identity, your team can decide together what the agent has access to and which tools it can use. Those two choices, access and tools, are team decisions about the agent itself.